`.jj` and `.sl` are the directories for Jujutsu and Sapling metadata, respectively. Claude Code 2.1.86 added both names to its VCS (version control system) directory exclusion lists. As a result, the Grep tool and file autocomplete in Claude Code, Anthropic's agentic coding tool, do not descend into the metadata of either system.